The `x-api-key` header carries your Compliance API key on requests to the Access Transparency log (beta), using the same key and scope as the Activity Feed. This curl command fetches the inclusion proof, the evidence that an event is in the log, for the event at position 41:

```bash
curl --fail-with-body -sS -G \
  "https://api.anthropic.com/v1/compliance/transparency_log/inclusion" \
  --data-urlencode "leaf_index=41" \
  -H "x-api-key: $ANTHROPIC_COMPLIANCE_ACCESS_KEY" \
  -H "anthropic-version: 2026-10-21"
```

The request also sends `anthropic-version: 2026-10-21`.